**Where to read bucket check results for Anthropic External Storage in Terraform**

To see how an External Storage bucket did on its latest recorded check, and when that check ran, a Terraform configuration reads two values: a Boolean named `healthy` and a String named `last_checked_at`. Neither can be set, because both are read-only. External Storage is a bucket in the organization's own cloud account that receives inference data from Anthropic. The Anthropic Terraform provider exposes the two values through its `anthropic_beta_external_storage` data source, where they appear in each of three nested schemas: `status.active`, `status.available` and `status.draining`.